**Q: I'm parsing responses. What fields should I expect on a tool use block for browser tools like `read_page`?**

In the Claude Platform's beta Messages API, the blocks for `read_network`, `read_page`, `right_click` and `screenshot` share one layout; `BetaBrowserReadPageToolUseBlock` is an example. Each has `type: "tool_use"`, an `id` string matching the pattern `^[a-zA-Z0-9_-]+$`, an `input` object of that tool's input type, a `name` equal to the tool's name, and `toolset_name: "browser"`. An optional `caller` field may be present as well. A `read_page` block, with an illustrative `id`:

```json
{
  "type": "tool_use",
  "id": "example_id_1",
  "name": "read_page",
  "toolset_name": "browser",
  "input": {"filter": "interactive"}
}
```

The `id` pattern allows letters, digits, underscores and hyphens.